**Q: I'm new to running the Claude Code self-hosted Agent Proxy, and ours is on a Linux VM. How do I get a replacement key onto the machine? Do I create a second key file?**

Write the new Agent Proxy key to the existing key file. In your own terminal, start the key script as the proxy's account:

```bash
sudo -u agent-proxy bash /usr/local/sbin/save-agent-proxy-key
```

With the script running, issue the key and paste it when the script asks for it. The script prints `Saved`.

If the old key was already wrong, expired, or revoked, restart the proxy next:

```bash
sudo systemctl restart agent-proxy
```

In a planned replacement where the old key still works, check the new key with `claude self-hosted-agent-proxy doctor` and revoke the old key afterward.